Tool execution does not have to happen in the container that Claude Managed Agents (beta) provisions for each session; it can run inside your own VPC or other infrastructure. For that you operate a worker, started either with the CLI command `ant beta:worker poll` or in SDK code through `EnvironmentWorker.run()`, and you use the `ANTHROPIC_ENVIRONMENT_KEY`. The configuration that enables this is `config: {type: "self_hosted"}`, and the arrangement is known as a self-hosted sandbox.